**Q: I keep sessions ready with `prewarm()` and claim one when a request comes in. If another session has sent it a message in the meantime, does that message land before my prompt? TypeScript Agent SDK.**

From version 0.3.347, it does not. That release of the Claude Agent SDK for TypeScript changed a claimed `prewarm()` session to deliver messages from other sessions after its first turn begins, not ahead of its prompt.

Your prompt therefore comes first in the claimed session, and messages from other sessions follow once the first turn is under way. Code that relied on those messages being delivered before the prompt needs adjusting.